**Lesson: how narrow or wide a Claude federation rule for AWS should be**

In Workload Identity Federation for the Claude API, a federation rule determines which tokens from AWS STS `GetWebIdentityToken` map to an Anthropic service account. The starting point is a rule tied to one IAM role:

```json
{
  "name": "prod-inference",
  "issuer_id": "fdis_...",
  "match": {
    "subject_prefix": "arn:aws:iam::123456789012:role/inference-worker",
    "audience": "https://api.anthropic.com"
  },
  "target": { "type": "service_account", "service_account_id": "svac_..." },
  "workspace_id": "wrkspc_...",
  "oauth_scope": "workspace:developer",
  "token_lifetime_seconds": 600
}
```

Outside `match`, this example identifies the registered issuer through `issuer_id`, points `target` at a service account, supplies a `workspace_id`, sets `oauth_scope` to `workspace:developer`, and sets `token_lifetime_seconds` to 600. Selectivity starts inside `match`, and it can be left as is, widened, or refined.

**One role.** The token's `sub` claim holds the calling role's ARN, written `arn:aws:iam::<account>:role/<role-name>`, and `subject_prefix` is checked against it. The `audience` field matches the audience that the workload handed to `GetWebIdentityToken`. An exact ARN, as above, is the normal choice.

**Several roles.** Replacing the role name with a wildcard gives `arn:aws:iam::123456789012:role/*`. The single justification for doing so is that multiple IAM roles should map to the same Anthropic service account.

**Finer than a role.** STS tokens include one more claim, `https://sts.amazonaws.com/`. Inside it are `aws_account`, `org_id`, `principal_id`, and whatever `request_tags` the caller passed. A `condition` written in Common Expression Language (CEL) can match on these values.

Whichever level applies, the rule should be as specific as the workload allows.